**Recent turns untouched, thinking invalid anyway**

An agent on Claude Opus 5.5 replaces its oldest exchanges with a short recap of its own and resends the most recent turns word for word, thinking blocks included. Those recent turns weren't edited, but the messages ahead of them were, so their thinking is invalid. The agent can strip the thinking out of the turns it keeps, or it can have the API produce the summary. Choosing one of these avoids failing the prefix check, which models with preserved thinking run on requests that return thinking blocks.